# Briefing: reading the Message Batches paths in the Claude API

Four Message Batches endpoints in the Claude API share just two paths. The HTTP method decides which operation runs. A Message Batch is a group of Message creation requests sent at once.

**The collection path: `/v1/messages/batches`**

- `POST /v1/messages/batches` is Create a Message Batch. It sends a batch of Message creation requests.
- `GET /v1/messages/batches` is List Message Batches. It lists all Message Batches within a Workspace, and the ones created most recently come first in the response.

**The single-batch path: `/v1/messages/batches/{message_batch_id}`**

Here `{message_batch_id}` is a placeholder for the identifier of one batch.

- `GET /v1/messages/batches/{message_batch_id}` is Retrieve a Message Batch. It is idempotent, so repeating the call has the same effect as one call, and it can be used to poll for the batch's completion.
- `DELETE /v1/messages/batches/{message_batch_id}` is Delete a Message Batch, and it deletes the batch named in the path.

**Choosing among them**

To submit new work, use `POST` on the collection path. To see which batches exist in a Workspace, use `GET` on that same path and read from the top for the newest. To check repeatedly whether one particular batch has completed, add its identifier and use `GET`. To remove a batch, keep the identifier in the path and switch the method to `DELETE`. The two `GET` operations differ in scope: the listing call covers a whole Workspace, and the retrieve call concerns a single batch.